A figure more than 10× a rep's own weekly average in Common Room usually reflects bulk or automated activity, so it carries the note "verify before reading as performance". A large open-task total is no cause for a flag on its own, because whole segments are often assigned automatically; the backlog flag needs `tasksOpen` climbing week over week as tasks done decline. Reps showing no actions in the 8-week context until the final two weeks could be new or back from a long gap, so they are labelled "new or returning" and spared low-number flags. These cautions come from the Common Room plugin's manager-report skill.